**I like rigor, so I'm designing a JSON schema for everything my Claude agent saves, including its running commentary. Overkill?**

Partly. JSON, or another structured format, is right for information that has structure, such as test results and task status, because it makes the schema requirements explicit to Claude. The running commentary is different: general progress and context work well as unstructured, freeform text. A workable split is a `tests.json` file where each test carries a status, plus a plain `progress.txt` with lines like "Fixed authentication token validation." Choose the format by looking at the content, and keep your schema for the data that actually has fields.